The **Continue in project** submenu of a Claude Code session you started yourself lets you choose one of your existing projects. A project (Projects are in public beta) is an ongoing conversation where Claude coordinates related work. When you pick one, that project opens and a message is sent on your behalf asking Claude to read the session and pick up where it left off. The original session stays in your session list, unchanged. On Team and Enterprise plans, **Continue in project** isn't shown.